Deprecated and Retired are different Claude model lifecycle states, and the practical gap between them is whether requests succeed. A Deprecated model is still functional. Anthropic no longer recommends it, though, and warns that it is likely to be less reliable than an Active (fully supported) model. A Retired model is no longer available for use, so requests to it fail. On the Claude API, that failure arrives from the Messages API as a 404 `not_found_error`.